An inventory agent for a warehouse makes many tool calls per task, and its Python developer plans to write code so that the growing history isn't re-uploaded at each step. The agent already uses the Claude SDK's beta tool runner, `tool_runner(...)`, which covers this. In SDK releases that ship the message thread helper (Python `anthropic` 2.2.0 or later, TypeScript `@anthropic-ai/sdk` 1.2.0 or later, among others), the runner uses a message thread by default on platforms that support threads. A message thread is a beta Messages API feature that holds the conversation on the server briefly, so later requests send only new messages. The runner's thread uses the `continue_unthreaded` behavior. If the API returns a `thread_unsupported_request` error, the runner re-sends that turn without the `thread` field and omits the field from every later turn too.